Priya, an advisor, prepped a review of a family's private-fund holdings last quarter, and the file is still in her working folder with her own notes typed into it. She runs the prep again this week and worries that the new version will wipe the old one. The `/alts-brief` skill in Anthropic's Claude for Financial Advisors plugin (GitHub repository anthropics/claude-for-financial-advisors) covers this case. It tells Claude to write the alternative-investments brief to a markdown file first. If the file it is about to write is already in the working folder, Claude has to ask the advisor whether to replace it before writing, and it must never overwrite it without her say-so. The skill also limits the contents: the file carries client data, so it holds what this review needs and nothing more.